`client.Files.Download()`, with a capital F and a capital D, is the C# and Go SDK method that downloads a file produced by Claude's code execution tool from the Files API. The Java, Rust and PHP SDKs expose the same operation in their own syntax.

```text
C#, Go:      client.Files.Download()
Java, Rust:  client.files().download()
PHP:         $client->files->download()
```

Each of these maps to `GET /v1/files/{file_id}/content`, and the file persists in the Files API until you delete it.